**Comparing Three In-Line Documentation Patterns for Claude Code Slash Commands**

In the plugin-dev plugin (anthropics/claude-plugins-official), the command-development skill's documentation-patterns reference describes three ways to use HTML comments inside the body of a slash command: commented sections, inline explanations and decision point documentation.

| Pattern | What the comments do | Example command in the reference |
|---|---|---|
| Commented sections | Label the parts of the command and describe what each part does | Complex multi-step command |
| Inline explanations | Sit beside steps and explain why they exist | Deployment command |
| Decision point documentation | Mark a pause and explain why the command cannot proceed automatically | Interactive deployment command |

Commented sections deal with structure. The example is split by `<!-- SECTION 1: VALIDATION -->`, `<!-- SECTION 2: ANALYSIS -->` and `<!-- SECTION 3: RECOMMENDATIONS -->`, and a descriptive comment follows each label. Its validation part uses the Bash execution syntax, an exclamation mark before a backticked command, to check for a Git repository:

```markdown
- Git repository: !`git rev-parse --git-dir 2>/dev/null`
```

Inline explanations give reasons. The deployment example notes that it checks the current branch to prevent deploying from the wrong one and that it runs tests to avoid deploying broken code. When a production deploy is not on the main branch, it warns the user and asks for confirmation.

Decision point documentation concerns a hand-off to the user. The example marks it with `<!-- DECISION POINT: User confirms configuration -->` and gives the riskiness of deployment as the reason for stopping. It displays the target, the current version and the new version, offers the replies "yes" (proceed), "no" (cancel) and "edit" (modify the configuration), and waits for input before the remaining automated steps.